# Decision guide: Resumable Messages on Amazon Bedrock

Resumable Messages is a beta feature of Claude's Messages API, enabled by the beta header `resumption-2026-10-08`. It lets a stopped turn be continued with a resumption token. These questions determine whether an Amazon Bedrock workload can use it.

**Is the workload in AWS GovCloud?** If so, the feature is not available. Elsewhere it is in beta on both `bedrock-mantle` and `bedrock-runtime`. The other platforms with the beta are the Claude API, Claude Platform on AWS, Claude Models on Google Cloud (Anthropic managed and Google managed), and Microsoft Foundry.

**Which API does it call on `bedrock-runtime`?** Choose InvokeModel, which supports the feature with or without streaming. Code built on the Converse API has to move to InvokeModel first.

**Does it run as a batch inference job?** A request in an Amazon Bedrock batch inference job receives no resumption token and can't send one.

**Does the design rely on Message threads?** They are unavailable on `bedrock-mantle` and `bedrock-runtime`, whether Resumable Messages is enabled or not.

**Will another AWS account resume the turn?** A token normally works only for the organization and workspace that received it. On Amazon Bedrock the AWS account takes their place, so the same account must send the resuming request. A token of type `available_on_other_model` is additionally tied to the platform.

If the workload passes these checks, send the beta header in the way the platform accepts beta features, and count the token toward Amazon Bedrock's request size limit.